**How to Start Building a Server with MCP Server Dev**

MCP Server Dev is a Claude plugin for building MCP (Model Context Protocol) servers. It contains three skills that can be combined, `build-mcp-server`, `build-mcp-app` and `build-mcpb`, and between them they cover the work from picking a deployment model and tool design pattern through scaffolding code, adding authentication and packaging for distribution.

**Step 1: Open the guided workflow.** Invoke the entry skill with its command:

```
/mcp-server-dev:build-mcp-server
```

Asking "help me build an MCP server" starts the same workflow.

**Step 2: Go through the five phases.** The `build-mcp-server` skill is the core of the plugin, and it proceeds in a structured sequence. It first interrogates your use case. Next it recommends a deployment model, then selects a tool-design pattern, then picks a framework. In the fifth phase it scaffolds your project.

**Step 3: Add widgets if the server needs them.** When the server calls for interactive elements such as a contact picker or a confirmation dialog, run:

```
/mcp-server-dev:build-mcp-app
```

**Step 4: Package a local server if you plan to distribute one.** An MCPB bundle is an installable package of a local server. To produce a distributable one, run:

```
/mcp-server-dev:build-mcpb
```

Steps 3 and 4 are conditional. The first applies to servers that need interactive widgets, and the second applies to local servers.